Whether a Claude Cowork user can share a skill or plugin depends on org-level switches and, where the organization uses custom roles, on what that user's custom role allows. Group sharing starts out turned off. To review these controls, an admin searches Organization settings for "Publishing" and opens that page, which also holds the two switches in question: "Skill sharing" and "Share with groups".